If the signing key for workers' tokens changed between your backup and your restore, a self-hosted Claude Managed Agents stack on Docker Compose now holds the outdated key again. The server generates a replacement at startup once the restored entry is gone. From the old Compose directory, delete `worker_token_key`:

```bash
echo "DELETE FROM store_config WHERE key = 'worker_token_key';" \
  | docker compose exec -T postgres sh -c 'psql -U "$POSTGRES_USER" -d "$POSTGRES_DB"'
```

Don't substitute values for `$POSTGRES_USER` or `$POSTGRES_DB`, because the `postgres` container supplies both.